**Trying a Claude Code self-hosted runner with Docker Compose**

To evaluate a self-hosted environment (public beta, Team and Enterprise plans) under Docker Compose, keep the environment secret in a local file, `./environment-secret`, and declare it as a Compose secret named `environment-secret`. The runner, which executes Claude Code cloud sessions on your infrastructure, reads it from `/run/secrets/environment-secret`. Add `restart: always` and `stop_grace_period: 90s`, and the result is the `claude-runner` service below. A restarted container keeps its writable layer, so production needs a container recreated per run.

```yaml
services:
  claude-runner:
    image: <your-registry>/claude-runner:latest
    command:
      - self-hosted-runner
      - --environment-secret-file
      - /run/secrets/environment-secret
      - --capacity
      - "4"
      - --base-dir
      - /workspace
    secrets:
      - environment-secret
    restart: always
    stop_grace_period: 90s

secrets:
  environment-secret:
    file: ./environment-secret
```